The morning after her company's move from claude.ai/design, a sales coordinator on a Team plan starts a slide deck in Claude and sees a long list of brand styles from departments she has never worked with.

The cause is a setting called Organization-wide sharing. If it is on when design systems move from standalone Claude Design to Claude, most published design systems that aren't private are shared with everyone in the organization. They also appear in each person's design system menu, which is the list she is looking at.

On individual plans nothing is shared, so this applies only to organizations. Turning the setting off now won't shorten her list: a design system that moved while it was on stays shared until someone who manages it stops sharing it.